**How a Claude Agent SDK hook is defined and invoked**

A hook in the Claude Agent SDK is built from three parts: an event that you choose, a matcher that you may add, and a callback function that you write. The matcher is optional. Once the hook is registered, each agent event that matches it causes the SDK to call the callback function, and the SDK then applies whatever the callback returns.